A developer at a logistics startup is building an automated pull request reviewer. She has been pasting the same paragraph of standing instructions at the top of every message, and she wants to state the reviewer's role once.

In Claude Managed Agents (beta `managed-agents-2026-04-01`), that role belongs in the agent's system prompt. It is the `system` string, a top-level field on `POST https://api.anthropic.com/v1/agents` that sits beside `name`, `model` and `tools`. Sessions then refer to the agent by ID. With raw HTTP in cURL:

```bash
curl -X POST https://api.anthropic.com/v1/agents \
  -H "Content-Type: application/json" \
  -H "x-api-key: $ANTHROPIC_API_KEY" \
  -H "anthropic-version: 2026-10-21" \
  -H "anthropic-beta: managed-agents-2026-04-01" \
  -d '{
    "name": "Code Reviewer",
    "model": "claude-opus-5-6",
    "system": "You are a senior code reviewer. Be thorough and constructive.",
    "tools": [
      {
        "type": "agent_toolset_20260401",
        "default_config": { "permission_policy": { "type": "auto" } },
        "configs": [
          { "name": "web_fetch", "enabled": false },
          { "name": "web_search", "enabled": false }
        ]
      }
    ]
  }'
```